Starting a session in which Claude works on one prompt repeatedly takes a single line: the command, then the prompt, then the options. With a limit of 10 iterations and "DONE" as the completion promise (the text Claude outputs to finish the loop), the line reads:

```
/ralph-loop "your prompt here" --max-iterations 10 --completion-promise "DONE"
```

The user's own task goes in place of "your prompt here". This `/ralph-loop` command belongs to the Ralph Loop plugin, which is listed in the Claude plugin marketplace.